**Where savings may come from in a cramped eval budget**

A developer comparing many Claude API speed changes on an eval finds that the next run costs more than they can spend. They can test on fewer tasks. They can also begin with a change that lowers the bill for everything afterwards, such as caching when input tokens make up most of a run's cost. One economy is ruled out: leaving today's setup out of the comparison. In a measured latency search that setup is called the side-by-side baseline, and it stays however little money there is.